Claude in Chrome reaches parts of the web that have no API. Anthropic names internal tools, legacy portals, admin consoles and invoice systems as examples. The extension works with the logins the user already has, on the tab in front of them. If the user drags more tabs into Claude's tab group, Claude works across all of those tabs.